An indie game developer, Yuki, generates character dialogue with Claude on Google Cloud's Vertex AI. Her prompts ask for a line followed by the marker "END", and her Python code chops off everything after that marker once the full reply has arrived.

Stop sequences replace that workaround. As the Claude Academy course on Claude with Google Cloud's Vertex AI describes them, they are a list of strings sent with the request in the `stop_sequences` parameter. The moment Claude generates any one of them, it stops and returns whatever it has produced up to that point.

```python
message = client.messages.create(
    model=model,
    max_tokens=1000,
    messages=messages,
    stop_sequences=["END"],
)
```

Here `client`, `model` and `messages` are the client, model name and message list that her program already has. Because the parameter is a list, Yuki can add more markers, and whichever appears first ends the response.